**Update Slack Channel (Claude Tag, Anthropic beta API)**

Update Slack Channel changes the settings that a Slack channel stores.

```
POST /v1/organizations/claude_tag/slack_channels/{id}
```

The update is partial. A setting left out of the request is unchanged, while a setting sent as null is cleared, so the channel inherits it. When any single value is refused, no setting in the request is stored. A group direct message takes no settings, and an update of one returns 400.